A library's catalogue bot works when a patron asks about one book. When someone asks about a book, a study room, and opening hours in the same sentence, the bot's follow-up request is refused by the API.

The likely cause is a loop written for a single tool call. In the Messages API, one Claude response can hold several `tool_use` blocks, each a request to run one tool. A loop that reads only the first block sends back one result. The other two calls never get theirs, and the API rejects the request.

The fix in Python is to gather every block from the response, `resp`, instead of stopping at the first:

```python
calls = [b for b in resp.content if b.type == "tool_use"]
```

The loop then runs each call and returns one `tool_result` block per call, all in the next user message.